Each Monday, a fantasy-football app has an agent write league recaps, then puts the finished job away. The developer's retry loop waits briefly and then shelves the job regardless of what it saw.

With Claude Managed Agents, a session's queryable status lags slightly behind the `session.status_idle` stream event, so the TypeScript SDK pattern polls before archiving:

```ts
let s
for (let i = 0; i < 10; i++) {
  s = await client.beta.sessions.retrieve(session.id)
  if (s.status !== 'running') break
  await new Promise(r => setTimeout(r, 200))
}
if (s?.status !== 'running') {
  await client.beta.sessions.archive(session.id)
}
```

The closing `if` is what the developer's version lacks. The loop also ends after ten tries spaced 200 ms apart, so a session can leave it still `running`. After those 2 seconds it should not be archived; let it settle or escalate. An open workflow run needs separate handling, since the archive might return a 400 even when the session is `idle`.